`cache_control` markers, `effort`, `max_tokens` and `tool_choice` lie outside the preserved-thinking check on the Claude API. That check, run by some Claude models, verifies that thinking blocks still match the conversation that produced them. Changing any of these four does not fail it. Passing the check is a separate matter from keeping the prompt cache: a top-level `effort` change should still be treated as starting the cache over.